A `for await ... of` loop over a list method visits every item on every page in the Anthropic TypeScript SDK. Claude API list methods are paginated, and the SDK fetches additional pages automatically as the loop advances. Write the call directly in the loop header, with no separate `await` in front of it:

```typescript
const all = [];
for await (const messageBatch of client.messages.batches.list({ limit: 20 })) {
  all.push(messageBatch);
}
```

When the loop ends, `all` contains the message batches from all pages.